Anthropic's guide "The AI investment firm" lists five jobs that middle-office compliance teams at investment firms do with Claude. They work with it to prepare alert queues, to review transcripts of expert calls, to answer policy questions, to run a first pass on marketing materials, and to track regulatory change. The guide groups these under the heading "Middle office: Compliance and legal".